**Setting up the Claude Managed Agents Compose stack a second time**

Returning to a self-hosted Claude Managed Agents installation that you've run with Docker Compose before, you keep the secrets file from that run and skip the command that creates it. Only a first setup writes the file, using a block that starts like this:

```bash
(umask 077; set -C; cat > .env) <<EOF
```

Compose looks for the stack's secrets next to `docker-compose.yml`, in the release archive's `compose` directory. The file it reads there is `.env`.